**Troubleshooting: Development Partner Program enrollment and data**

The Development Partner Program is Anthropic's voluntary program for sharing an organization's Claude Code sessions to improve Anthropic's services, including model training.

**"I went to opt out and landed on a Data controls page."**
On a prepaid billing account, the opt-out starts at the Data privacy page of the Claude Console. When a Data controls page appears instead, scroll down. Find "Join our Development Partner Program to help improve Claude," click "Leave," and then click "Leave Development Partner Program" to confirm. These steps are for an admin who is authorized by the organization to enter into agreements.

**"We left our prepaid account's enrollment and want it back."**
Rejoining from the Claude Console isn't possible after leaving.

**"We left. Is our earlier data gone?"**
Not necessarily. An organization is free to leave whenever it likes, but what it provided before leaving is still stored for up to two years.

**"How is shared data handled while Anthropic holds it?"**
Storage is secure and lasts up to two years. Data that goes into model training is not associated with other customer information.

**"We pay by invoice and don't know whether we qualify."**
Organizations on invoice billing should contact their Anthropic account executive to see if they are eligible. Accounts on a zero data retention agreement are not eligible.